**Your permissions become the agent's permissions**

Start an experimental worker under your own account for a self-hosted Claude Managed Agents server, and the agent's commands run as you, in a shell with no restrictions. Every file open to you is open to them, including the quickstart stack's `.env` and its keys if the stack is on that machine. Two precautions follow. Prefer a machine that you can throw away. Also launch the worker from a fresh shell that lacks the server API key, meaning one in which `ANTHROPIC_API_KEY` isn't set.